**The new Claude model can't use the old model's thinking anyway, so can I trim the history when I see `model_binding_mismatch`?**

No, keep sending the whole conversation. A `thinking_dropped` entry with reason `model_binding_mismatch` says that the model handling this request can't read thinking blocks from the model that produced them. Your code didn't break anything, and there's nothing to repair.

A neighboring reason, `organization_binding_mismatch`, also comes with type `thinking_dropped`. It means a different account produced the block, so the Claude API dropped it. That one isn't yours to fix either.

Both show up in the response's `input_transformations` array when you send the `thinking-binding-controls-2026-08-01` beta header. The reason that does point at your code is `prefix_binding_mismatch`.